**`ANTHROPIC_API_KEY` takes precedence over `ANTHROPIC_AUTH_TOKEN`**

`ANTHROPIC_API_KEY` wins when it is set alongside `ANTHROPIC_AUTH_TOKEN`: the SDK and the `ant` CLI send the API key and leave the access token unused. This matters for customer-managed encryption key (CMEK) setup with the Claude Platform Admin API, where the calls need an access token with the `org:admin` scope. Set the token variable and unset the API key variable:

```bash
export ANTHROPIC_AUTH_TOKEN="<access-token>"
unset ANTHROPIC_API_KEY
```